The Individual Contributor License Agreement for Claude for Financial Advisors (v2.2) says that Anthropic must have a signed Contributor License Agreement, or CLA, on file from each Contributor. The stated reason is to clarify the intellectual property license granted with Contributions. According to its text, the agreement protects the Contributor as well as Anthropic and its users, and it does not change a Contributor's rights to use their own Contributions for any other purpose.